**Q: I assume Presien had to rebuild its whole data stack to bring Claude in. How long did that take?**

A: There was no rebuild of that kind. Presien, a physical AI company serving construction and mining, built its MCP server integration in weeks on top of the data infrastructure it already had. The MCP servers are how Claude reaches Presien's data and tools, and the product involved is the Claude Platform. Presien made the connection to extend /loop, its agentic intelligence platform, which reasons over live worksite data around the clock and surfaces risks before they become incidents. The long effort came earlier: the company spent six years building the proprietary data infrastructure itself.